**I was browsing anthropics/oncall-kit on GitHub and found INC-2020.md. Did that outage really happen?**

No. The file `test-fixtures/corpus/threads/INC-2020.md` in Anthropic's `anthropics/oncall-kit` repository is a test fixture, and its heading says so: "INC-2020 — 2026-06-21 (FICTIONAL — test fixture)". It records no real incident.

It is a sample incident thread. An account called `alerts-bot` reports that the `mq-depth` alert is firing, and a made-up engineer, Dan Kovac, picks it up. He looks at the `mq.depth` panel, searches the coordinator logs with `grep 'lease\|lock' coordinator.log`, and checks whether a deploy touched the coordinator in that window. He names the root cause as "serialized giant PR again", applies the fix "split batches", and resolves the incident at the +20m mark, once metrics are back to baseline.